The paid levers in Claude API latency optimization number eight: fast mode, pre-warming, a longer cache duration, keep-alives, hedged requests, concurrent subagents, a larger model and a higher effort level. A lever here means a change tried in the hope of shortening the wait, and each of these costs money. Before one is measured, its added cost is set beside what a task costs today, and that added amount is taken from the lever's current documentation page.